A backend developer at a meal-kit startup tags her agent's memory containers with labels such as owner, region and status. To change one label, her code resends the whole set, because she fears that anything omitted will vanish.

That workaround is unnecessary. On the Claude API's beta Update a Memory Store endpoint, `POST /v1/memory_stores/{memory_store_id}`, the `metadata` body parameter (an optional map or null) describes changes to apply to the memory store's key-value pairs. Keys she leaves out keep their values. A key set to a string is added or replaced, and a key set to `null` is removed.

```json
{
  "metadata": {
    "owner": "kitchen-team",
    "status": null
  }
}
```

This body sets `owner`, deletes `status` and leaves `region` untouched. After the change, the store's metadata can hold at most 16 pairs.